**Q: Did Anthropic publish something arguing for fewer subagents? Who wrote it and when?**

Yes. Diane Sarkis wrote "Building agents: When to fold subagents into your main agent loop," a Claude Platform article that Anthropic published on October 22, 2026. Its central claim is that using fewer subagents, in favor of progressively disclosed context and tools, can improve quality while reducing cost and latency. Progressive disclosure means the agent sees short descriptions of its skills and tools, and these load in full only when needed. The article covers when such a migration makes sense and how to carry it out, drawing on practices Anthropic learned from building agents in large organizations.